**Biggest page size for the Rate Limits API lists? Want everything in one round trip.**

The `limit` query parameter accepts 1 to 1,000, but for your goal you should leave it out. On both list endpoints, organization and workspace, omitting `limit` returns every remaining entry in one response, and `next_page` comes back as `null`.

Paging matters once you do send `limit`. When that value cuts the list short, `next_page` contains a cursor. Send the cursor as the `page` query parameter on the next request, repeat the same filters you used the first time (such as `group_type`), and continue looping on `next_page` until it is `null`. A client that stops after the first response would miss the remaining entries.